A small consultancy sells a catalog-writing agent to auction houses and deploys it on whichever platform each client already uses. Its engineers keep one hardening template and plan to apply it unchanged everywhere.

Availability isn't the obstacle. Claude Managed Agents is in beta, with the header `managed-agents-2026-04-01`, on four platforms: the Claude API, Amazon Bedrock, Claude Platform on AWS, and Claude Models on Google Cloud (Anthropic managed).

The security settings do differ, so the template needs two platform notes. For clients on Amazon Bedrock, some settings are not available and others have different defaults, which means checking what differs there first. For clients on Claude Models on Google Cloud (Anthropic managed), the engineers need to understand access through Google Cloud IAM before they count on workspaces to limit who can reach what.